**The Setup script row in a Claude Code cloud environment**

The **Setup script** row is where you give your own Claude Code cloud environment the Bash script that runs before Claude Code launches. Add or edit the environment and select that row. In the box that opens, type or paste the script, or select **Choose file** to replace the box's contents with the text of a file up to 64 KB, such as `setup.sh`. Finish by selecting **Add environment** or **Save changes**.